The list of blocked Microsoft Purview sensitivity labels in Claude Enterprise is a single list. Owners choose the labels that go on it, and it covers both the Microsoft 365 connector and the Claude add-ins for each Office app, namely Claude for Excel, PowerPoint, Word, and Outlook. Label blocking depends on the labels Microsoft reports and doesn't cover all files or surfaces.